A grocery delivery service answers "where is my order?" chats at very high volume through the Claude API, and its engineers have finished porting the code to Claude Opus 5.6. One of them proposes flipping every shopper over at noon.

Two steps in the Claude Opus 5.6 migration checklist argue against that plan. The final step, which applies to every starting model, is to test in a development environment before switching production traffic. Testing matters because a Messages API request that works on the current model can return a 400 error on Claude Opus 5.6 when only the model ID has changed.

The second step is specific to the Claude API: heavy traffic should move gradually. So the team runs its chats against `claude-opus-5-6` in development first, then shifts shoppers across gradually instead of in one cutover.